A long conversation with Claude can exceed its context limit and lose important information. One way to prepare is to start summarizing early: when the token count crosses a soft threshold, a background job writes a summary of the conversation, called the session memory, well before the context fills up. The Claude Cookbook calls this approach instant compaction and demonstrates it with the Anthropic Python SDK in "Session memory compaction", a recipe published on January 16, 2026.